**We have several cache TTL options set at once in Claude Code. For subagents, which one actually wins?**

For requests outside the main conversation, such as subagents, workflows, and background work, `CLAUDE_CODE_SUBAGENT_PROMPT_CACHE_TTL` sits in the middle. It takes precedence over two things: the `subagentPromptCacheTtl` setting and the `ENABLE_PROMPT_CACHING_1H` variable. One variable outranks it: `FORCE_PROMPT_CACHING_5M` overrides it.

For example, if `ENABLE_PROMPT_CACHING_1H` is set and `CLAUDE_CODE_SUBAGENT_PROMPT_CACHE_TTL` is `5m`, the `5m` choice applies to those requests. If you set it to `1h` and it doesn't seem to take hold, look for `FORCE_PROMPT_CACHING_5M`. The variable accepts only `5m` or `1h`, 1-hour cache writes are billed at a higher rate, and Claude Code v2.1.242 or later is required.